The Claude Fable 5 and Claude Mythos 5 system card is a single document that covers two models. It reports Anthropic's safety evaluations and deployment decisions for both of them, and it is published at https://www.anthropic.com/claude-fable-5-mythos-5-system-card. Claude Mythos 5 has the same specifications and pricing as Claude Fable 5, but it is offered separately for defensive cybersecurity workflows.